**Retrospective: an eval loop that outgrew its approved spend**

*The team and dollar amounts here are illustrative.*

**Background.** A team ran an eval hill-climb on a Claude-powered app: repeated rounds of changing the app and rerunning a fixed eval. They priced it with `(N + 1) × R × $X`, which covers the baseline plus each planned round. With N = 6 rounds, R = 2 reps per case and $X = $4 for one pass at one rep, the estimate was 7 × 2 × $4 = $56. The owner approved a $60 ceiling.

**What happened.** After approval, reps were raised to 3, which moved the projected total to 7 × 3 × $4 = $84. Nobody told the owner. In round four an engineer noticed the spend and dropped some cases without announcing it.

**First error.** The rounds, reps and case count in an approved estimate must be the ones that actually run. When reps or the data split push the total past the ceiling, the overrun is raised before the loop proceeds.

**Second error.** The default is the same set of cases in every round, and it is never silently cut down to fit a budget.

**What the owner should have been offered.**
- Fewer rounds.
- Fewer reps.
- A cheaper judge model, for a model-graded eval.
- A deliberate trim to the discriminating cases: rank cases by how much their results varied across reps in the baseline run, keep the top K, and finish by running the full set on both the baseline and the winner as confirmation.

Under any of these choices, the case set stays identical from round to round by default.